A DevOps engineer runs a nightly script that calls `claude -p` and a small service built on the SDK. One morning she opens the list of past sessions to continue her own conversation and notices that none of the automated runs appear. She wonders whether something broke.

What she sees is intended. Claude Code 2.1.90, dated April 1, 2026, changed the `--resume` picker so that it no longer shows sessions created by `claude -p` or by SDK invocations. She opens the picker as before:

```
claude --resume
```

The list leaves out those two kinds of sessions, which spares her from scrolling past scripted runs to find the conversation she had by hand. The change was to what the picker displays.